**Parameters of Delete Service Account Workspace Member**

Delete Service Account Workspace Member in the Claude API takes two path parameters, both strings. `workspace_id` is the ID of the workspace, and `service_account_id` is the ID of the service account to remove from it. They fill this path:

```
DELETE /v1/organizations/workspaces/{workspace_id}/service_accounts/{service_account_id}
```

The endpoint also accepts an `anthropic-version` header, which is an optional string.